To start collecting entries toward four months of the Max plan, an eligible Claude user opened Claude on desktop or mobile and looked at the bottom left corner. An in-app banner there held a referral link unique to that user. Sharing was permitted both directly with friends and family and publicly on social media, though only unique new users who sent a message counted. That banner was the starting point of the Claude 4 Invite Contest.